**We run Claude Managed Agents workers in both Python and Go. I figured each language would give up on a dead MCP server at a different time. Do they?**

They give up at the same point. On a self-hosted worker for Claude Managed Agents (beta), a wrapped MCP server is one whose tools your worker calls through an MCP client on the agent's behalf. When that client has no timeout and a call hangs, the Python SDK and the Go SDK rely on one backstop: the worker's tool call limit. It fires after 325 seconds in both languages, and only then does the hung call become an error tool result. To get the error sooner in either language, set a timeout on the MCP client.